Plugin names are normally unique within a marketplace on Claude Platform, and that rule gives you a way to test a failed plugin creation in the Plugins API. If the first attempt made the plugin, its name is normally taken, and a repeat of the request reveals this in its response. So when you cannot tell whether a new plugin was stored after a `5xx` or a lost response, the check is to resend the Create a plugin request.